**Q: Still have `claude-opus-4-5-migration` in Claude Code. I assume it updates by itself like my other old plugins?**

This one doesn't follow that rule. Most plugins from the deprecated `claude-code-plugins` marketplace can stay in place because they update from the `claude-plugins-official` repository, but `claude-opus-4-5-migration` is retired and should be removed. Uninstall it from your shell:

```
claude plugin uninstall claude-opus-4-5-migration@claude-code-plugins
```

The name after `@` is `claude-code-plugins`, the deprecated marketplace in the `anthropics/claude-code` repository, and not `claude-plugins-official`. You can leave the marketplace itself as it is after removing the plugin.